The `description` field of the `wolfram_alpha` tool, in the Claude Cookbook Python recipe on the Wolfram Alpha LLM API (April 3, 2024), explains the tool to Claude. It says that the tool allows querying the Wolfram Alpha knowledge base and lists three kinds of request it suits: mathematical calculations, scientific data, and general knowledge questions.

```python
"name": "wolfram_alpha",
"description": "A tool that allows querying the Wolfram Alpha knowledge base. Useful for mathematical calculations, scientific data, and general knowledge questions.",
```